Two backend developers on the same Team plan share identical shell profiles, both exporting `DISABLE_TELEMETRY`. Luis can pick up his desk session from a browser at home, while Amara gets an error every time. The feature they are using is Claude Code's Remote Control, and Amara's error is "Remote Control requires feature-flag evaluation". Her install is v2.1.200.

The version explains it. On Claude Code v2.1.154 through v2.1.282, setting either `DISABLE_TELEMETRY` or `DO_NOT_TRACK` produces this error. Amara's fix is to update Claude Code to a version that supports Remote Control with these variables set.

After updating, Remote Control stays available with the variable on Pro, Max, Ultra, Team, and Enterprise plans, as long as `CLAUDE_CODE_DISABLE_FEATURE_FLAGS` and `DISABLE_GROWTHBOOK` are unset. If her organization requires Trusted Devices, she has to unset the variable.